# Troubleshooting Claude Tag: "I corrected Claude, but my teammates still get the old answer"

**Symptom.** You use Claude Tag, where Claude works in your workspace like a teammate. You corrected Claude on a detail and it saved the correction, yet its replies to colleagues do not reflect the change.

**Likely cause.** The conversation took place in a direct message (DM). Whatever Claude saves from a DM stays with you, and so does the answer itself. Neither reaches your colleagues.

**Fix.** Make the correction in the public channel where the work happens. A correction that Claude saves there is added to the channel's notes, the stored learning Claude uses when it answers anyone in that channel. Later replies then improve for all of the channel's members.

**Underlying habit to look for.** This problem often points to DMs and private channels being used for every request. Those spaces are correct for work that belongs only to you or only to one group. Used for anything else, they keep work private that had no need to be private. Continue to DM Claude about whatever you would DM a teammate about, and move requests the team could use into the open.

**Check after moving.** The tools available to Claude differ from one place to another. To see what applies in the channel or DM you are now in, ask Claude directly:

> what can you access from here?